# Code review: a shell script that opens Bedrock sessions

The pull request adds a curl script that creates Managed Agents (beta) sessions on Amazon Bedrock. This was the submitted body:

```json
{
  "agent": "agent_011CZkYpogX7uDKUyvBTophP",
  "environment_id": "arn:aws:bedrock-agentcore:us-east-1:111122223333:runtime/example-sandbox-a1b2c3d4e5",
  "role_arn": "arn:aws:iam::111122223333:role/ExampleRole",
  "execution_identity": {"type": "aws_role", "role_arn": "arn:aws:iam::111122223333:role/ExampleRole"},
  "resources": [
    {
      "type": "s3_mount",
      "s3_uri": "s3://acme-agents/outputs/{session_id}/",
      "region": "us-east-1",
      "mount_path": "/mnt/outputs",
      "mount_as": "read_only",
      "is_output": true,
      "description": "The finished claim report"
    }
  ]
}
```

**Blocking: two role fields.** Top-level `role_arn` is the older name for `execution_identity`, and a request containing both fails with a 400 error. Keep the `execution_identity` object. Confirm that the ARN is the IAM role the session should run as. That role is distinct from the execution role of the sandbox in `environment_id`, and it stays the same for the life of the session.

**Blocking: mount mode.** The `s3_mount` entry mounts an S3 folder and marks it as the place for finished work, yet asks for `"read_only"`. A writable output folder pairs `"mount_as": "read_write"` with `"is_output": true`. The other fields in the entry are fine as written.

**Approved: URL, headers and signing.** With the corrected body saved as `body.json`, the call is:

```bash
curl https://bedrock.$AWS_REGION.amazonaws.com/anthropic/v1/sessions \
    -H 'Content-Type: application/json' \
    -H 'anthropic-version: 2026-10-21' \
    -H 'anthropic-beta: managed-agents-2026-04-01' \
    --aws-sigv4 "aws:amz:$AWS_REGION:bedrock" \
    --user "$AWS_ACCESS_KEY_ID:$AWS_SECRET_ACCESS_KEY" \
    -H "x-amz-security-token: $AWS_SESSION_TOKEN" \
    -d @body.json
```

The `POST` goes to the Bedrock host for `$AWS_REGION`, and the same Region appears in the AWS SigV4 signing string, which ends in `bedrock`. The access key ID and secret are joined by a colon for `--user`, and the session token has its own header. The API version is `2026-10-21`, and the beta value is `managed-agents-2026-04-01`.